**Waiting for a sign-in after republishing OAuth metadata**

After you publish new OAuth metadata behind a Claude Enterprise MCP tunnel, the only available step is to wait for a sign-in at which Claude fetches the metadata afresh. Until then, Claude works from a version it stored earlier, and that version can't be purged. If the values in question are the issuer or endpoints configured through a Tunnel OAuth configuration, the stored version plays no part in them. The cause of the delay is Claude's saved copy of the OAuth metadata.